**Building a key inventory script: which field holds a Claude API key's expiry?**

*I'd rather not click through the Console every week to see what is running out.*

Read `expires_at`. Alongside the key expiration feature released on July 8, 2026, the Admin API started reporting each key's expiration in that field of the List API Keys response. Your script can call List API Keys, compare every key's `expires_at` with the current date, and flag the ones that need a replacement soon.

The value reflects a choice made when the key was created in the Claude Console, where the options were a preset, a custom duration, or **Never**. Keys that already existed when the feature shipped were left unaffected by it.